**Hello! `ant beta:agents list` works from my laptop, yet the worker in my new per-session container can't reach our self-hosted Claude Managed Agents server. I reused my terminal's variables. Any idea?**

Look at `ANTHROPIC_BASE_URL` first. With the quickstart stack, your terminal probably has this:

```bash
export ANTHROPIC_BASE_URL=http://127.0.0.1:8400
```

That value suits clients and workers running directly on the machine that hosts the stack, but a session's container can't reach the server at it. Give the container an `ANTHROPIC_BASE_URL` that is reachable from inside the container.

Since you copied variables, review the credentials too. A session's container should hold the work item's secret, through `ANTHROPIC_WORK_SECRET_FILE`, and not `ANTHROPIC_ENVIRONMENT_KEY`. The server API key also stays off machines that run workers.